**Q: Genes are matched. What's left to do to my query AnnData before building the scArches model?**

Two things remain, according to the scArches query-mapping workflow in the scvi-tools skill of Anthropic's bio-research plugin. First, store the raw counts in a layer named `"counts"` by copying `adata_query.X`. Second, call `prepare_query_anndata` with the query object and the loaded reference model, which aligns the query data structure to match the reference.

```python
# Store raw counts
adata_query.layers["counts"] = adata_query.X.copy()

scvi.model.SCVI.prepare_query_anndata(adata_query, reference_model)
```

Here `adata_query` holds the new cells being mapped, and `reference_model` is the pre-trained SCVI model. The workflow creates the query model only after this preparation step.